**Q: Which env vars are strictly mandatory for Claude Code on Claude Models on Google Cloud (Anthropic managed)?**

One always is, and one usually is. `CLAUDE_CODE_USE_ANTHROPIC_GOOGLE_CLOUD` is required in every case. Setting it to `1` makes Claude Code send its model requests to Claude Models on Google Cloud (Anthropic managed).

`ANTHROPIC_GOOGLE_CLOUD_WORKSPACE_ID` holds your workspace ID, the value beginning with `wrkspc_`. It is required too, with a single exception: you can omit it if you set `ANTHROPIC_GOOGLE_CLOUD_BASE_URL`, which replaces the base URL that Claude Code would otherwise build from your project, location, and workspace ID.